**Live output now, a complete object afterward (Anthropic Java SDK)**

Displaying a Claude reply as it streams and saving the finished reply to a conversation history are compatible goals. The events only need to be recorded on their way through, and the helper for that is `MessageAccumulator` from `com.anthropic.helpers`.

```java
MessageAccumulator messageAccumulator = MessageAccumulator.create();
// For every RawMessageStreamEvent in the stream:
messageAccumulator.accumulate(event);
// Once the stream is over:
Message message = messageAccumulator.message();
```

The resulting `Message` resembles the result of a non-streaming call. Its counterpart for assembling a `BetaMessage` is `BetaMessageAccumulator`, which follows identical steps.